**A colleague told me that Michał Nedoszytko, from Anthropic's "Claude Code for Healthcare" webinar, is the ER doctor who co-founded MDCalc. Did she get that right?**

She mixed up two speakers. Michał Nedoszytko, MD, PhD, is a cardiologist at Cliniques de l'Europe and a Claude Code Hackathon winner. The emergency medicine physician who co-founded MDCalc and Offcall is Graham Walker, MD. Both appear in Anthropic's on-demand webinar "Claude Code for Healthcare: How Physicians Build with AI," where Dr. Nedoszytko is featured as a physician who builds clinical applications with Claude Code without an extensive coding background.